**Q: I'm typing out MCP schema objects for a server implementation. How does the `_meta` on a listen result differ from the `_meta` on other results?**

A: It adds one required key. In Model Context Protocol (MCP) version 2026-07-28, the result of a `subscriptions/listen` request uses `SubscriptionsListenResultMetaObject`, which extends the ordinary `ResultMetaObject` with a subscription-stream identifier:

```ts
interface SubscriptionsListenResultMetaObject {
  "io.modelcontextprotocol/serverInfo"?: Implementation;
  "io.modelcontextprotocol/subscriptionId": RequestId;
  [key: string]: unknown;
}
```

The key `io.modelcontextprotocol/subscriptionId` must be present, while `io.modelcontextprotocol/serverInfo` is inherited from `ResultMetaObject` and stays optional in the type. The index signature allows further keys, but all key naming rules from `MetaObject` apply to this object, and `MetaObject` is also where the reserved prefixes are defined.